An HR-scheduling vendor is writing a runbook for the day its Access Transparency check fails before reaching any individual event. `axt-verify`, Anthropic's verifier for the transparency log (beta), exits with status `1` for these problems with checkpoints, the log's signed statements:

- The origin line is wrong.
- A valid signature is missing from any key built into the release.
- The signed note is malformed, for example with a root hash that is not 32 bytes.
- The log shrank or cannot prove that it extends the saved checkpoint. The output carries both checkpoints and the proof.
- Two signed checkpoints have the same tree size and different root hashes. The output carries both.
- A checkpoint file passed with `--from` does not verify under the release's built-in ECDSA key.
- A `--from` or `--from-trusted` file has another organization's origin.

The runbook should say to keep the state file and the output.